After joining a publishing house that runs a Claude Enterprise organization, Dmitri dusts off an approach from his last job: filtering invitations by the role names `admin` and `developer`. His previous employer had a Console organization, and those names do not carry over.

The `roles[]` query parameter of List Invites (`GET /v1/organizations/invites`, in the Claude API's beta organization API) accepts different values for each organization type. Claude Enterprise organizations accept `user`, `owner`, `primary_owner`, `membership_admin` and `managed`. The values `admin` and `developer` are on the list for Console and API organizations instead.

To see invites for owners and membership admins, Dmitri repeats the parameter, and the values are OR'ed together:

```bash
curl -G https://api.anthropic.com/v1/organizations/invites \
    -d 'roles[]=owner' \
    -d 'roles[]=primary_owner' \
    -d 'roles[]=membership_admin' \
    -H 'anthropic-version: 2026-10-21' \
    -H "Authorization: Bearer $ANTHROPIC_API_KEY"
```